**Q: Our agent edits some files in the local project and some on a network share. With checkpointing turned on, can I roll back both sets?**

Only the local ones. File checkpointing in the Claude Agent SDK records modifications made through the Write, Edit, and NotebookEdit tools so that you can restore files to an earlier state, but it tracks local files only. Remote files and network files are not tracked.

Setting `enable_file_checkpointing=True` (Python) or `enableFileCheckpointing: true` (TypeScript) therefore doesn't give you a restore point for the files on the share. Don't count on `rewind_files()` (Python) or `rewindFiles()` (TypeScript) to bring those back to their previous content.